Say you want to give a Claude Managed Agents agent a heading and a follow-up note on separate lines, from the terminal view of `ant beta:sessions connect` in `ant` CLI 1.32.0 or later. Type the first line, start the next one with Ctrl+J or Alt+Enter, and finish the text. Submitting it produces a `user.message` event, and the key that submits is Enter. This is unavailable once the session has been deleted or is `terminated`, because the terminal view then becomes read-only.